**Q: Suppose my Caffeine app tracks my projects. To find out which one makes the most money, I'd need to build a reporting dashboard first, right?**

Not according to Caffeine's listing in the Claude marketplace. It says an app's data becomes "a living model of your business you can simply ask." You pose a plain-language question, and the listing's own example is "which project is most profitable?" You get an answer instead of building a dashboard. Caffeine, an AI app builder that turns plain-language descriptions into hosted web apps, frames this as the software doubling as a source of insights in addition to being a tool.